# Exercise set: routes in the MCP tunnel proxy

These exercises concern the proxy for MCP tunnels on Claude Platform (research preview). Its `routes` field maps incoming hostnames to upstream MCP servers. The domain `tunnel.example.com` stands in for the base domain assigned to a tunnel.

```yaml
tunnel_domain: tunnel.example.com
routes:
  tickets: http://10.0.4.7:9000
```

**1. Which upstream serves a request for `tickets.tunnel.example.com`?**
The proxy first looks for an exact hostname key and finds none. It then strips the `tunnel_domain` suffix, is left with `tickets`, and selects `http://10.0.4.7:9000`.

**2. What changes if `tunnel_domain` is emptied?**
The bare key `tickets` stops being usable. With no base domain set, keys must be exact full hostnames, here `tickets.tunnel.example.com`.

**3. Is `http://10.0.4.7:9000/mcp` a valid upstream value?**
No. A path causes rejection at config load with `invalid upstream (must be scheme://host:port)`. Matching considers only the hostname, and the request's own path and query string are forwarded to the upstream unchanged.

**4. Is `http://10.0.4.7` valid?**
It is not, because the port is mandatory. Each value must be exactly `scheme://host:port`.

**5. May the routes be written as a YAML list of entries?**
They may not. The field is a flat string map, `map[string]string`.

**6. Which name must the proxy's server certificate carry for this route?**
Its Subject Alternative Name needs a DNS name matching `<route>.<tunnel-domain>`, which here is `tickets.tunnel.example.com`. The wildcard `*.tunnel.example.com` satisfies this and covers all routes with one certificate.